**SSE pass-through for LLM gateways used with Claude for M365**

Server-Sent Events (SSE) pass-through is the gateway capability to verify when streaming responses fail or hang in the Claude for M365 add-in. It applies to organizations that route the add-in's requests through an LLM gateway to their chosen provider. Some proxy configurations strip SSE connections and others buffer them, and either behavior prevents streaming responses from reaching the add-in in Excel, PowerPoint, Word, or Outlook.